**Q: What is the Runway (runway.team) connector for Claude actually for?**

It is for teams that ship mobile apps. The connector's listing on the claude.com marketplace describes its purpose as "Automate, coordinate, and monitor your team's mobile app releases." The connector works by giving AI agents access to your Runway instance. Once it is added to Claude, an agent can work with that instance through named tools such as `get_app`, `create_release` and `get_org`. In short, the three jobs it covers are automating releases, coordinating them across the team and monitoring them, and the means is agent access to Runway.